A developer of a real-estate listing checker wrote a cleanup job that loops over every helper in a session and puts the finished ones away. Since the lead agent began writing programs that fan work out across many listings, the job can't put some of those helpers away.

The stubborn ones belong to a workflow run. In Claude Managed Agents (beta), a workflow is a program that the primary thread's agent writes and the server runs, and a run creates its own session threads. The server archives those threads itself. A client has no need to archive them, and it isn't allowed to while the run is open.

The fix is to have the cleanup job pass over them. On a listed thread, `workflow_run_id` is `null` (`None` in the Python SDK) except on a run's threads, so the job can archive only child threads where that field is empty. Run threads are also exempt from the 25-child-thread limit.